A score and a markdown report together make up a finished TestDino audit report. Sending it to the TestDino MCP server can happen in two ways, depending on which tools the server exposes:

```text
submit_audit_report
test_audit   action: "analyze", plus score and markdownReport
```

The first is the current tool and the second is the legacy route. The TestDino plugin's `testdino-audit` skill lists this submission as the fourth step of its preferred flow.